Imagine deleting one of your team's responses from an Amazon S3 bucket used for Enterprise Frontier Safeguards (beta) customer-owned storage and expecting it to be gone. An earlier version remains, as it does for Safety Case files and for anything replaced or expired. For immediate removal, delete every version of the file. Otherwise the earlier version of a file other than a summary lasts for another full period of `ReviewExpiryDays` days, which is 2,555 by default.